**Our Owner confirmed the fingerprint matches the CA that setup added to our Claude Enterprise MCP tunnel. Can I fire off the test call immediately?**

Only once the new certificate is everywhere it needs to be. After the install's certificate authority (CA) fingerprint matches, the wait depends on your deployment tool:

- **Helm:** hold until no old pod remains.
- **Docker Compose:** hold until every added host has the new server certificate.

After that, test the tunnel with a tool call. A passing test is what allows you to revoke the old CA, so the matching fingerprint alone doesn't finish the check. For a research preview tunnel, the procedure is valid only on release 3.0.0 or later.